Choosing between French businesses involves knowing when they are open, what reviewers say and how to reach them. A user can check those things, along with photos and practical information, inside a Claude conversation, according to the marketplace listing of the plugin that provides them. The same listing says the user moves from searching to making contact while staying in the chat. The plugin making this claim is pagesjaunes.